Marisol, a freelance web developer on a Claude Pro plan, read about Opus 4.5 in late November 2025 and wanted to try it in Claude Code on a client's project. Her access came in two steps. Claude Code 2.0.51, released November 24, 2025, added the Opus 4.5 model and let Pro users purchase extra usage to reach it in Claude Code. That release also introduced Claude Code for Desktop, downloadable at claude.com/download. On December 3, 2025, Claude Code 2.0.58 gave Pro users access to Opus 4.5 as part of their subscription. Between those two dates, a Pro subscriber like Marisol got Opus 4.5 by buying extra usage, and from 2.0.58 it came with her Pro plan. She could confirm her installed release by running `claude --version`.